**Q: Key rotation for a Claude API Workspace with a customer-managed key: I just send a new `external_key_id`, right?**

That won't work. `external_key_id`, the field in Update Workspace (`POST /v1/organizations/workspaces/{workspace_id}`) that points to a customer-managed encryption key (CMEK) configuration, is write-once. A key that has been attached to a Workspace stays attached and cannot be replaced by a different one.

Rotation happens on your side instead. Rotate the underlying key in your cloud KMS (key management service), which changes the key material. The Workspace's `external_key_id` keeps the same value before and after the rotation, so there is no new ID to send.